Tool calls, function arguments, explanatory text and any active thinking all draw on Claude's output tokens, and one Claude Platform setting governs the lot. Turn it down and Claude makes fewer tool calls and writes them more tersely; turn it up and responses become more thorough, with no change of model required. Thinking is not a prerequisite for any of this. The setting is the effort parameter, sent in the Messages API as `output_config.effort`.